`https://api.zoom.us/v2/aiservices/scribe/jobs` is the URL to which the Zoom plugin's scribe example submits a Zoom Scribe batch job. The method is POST, and two headers are sent: `Authorization: Bearer $TOKEN`, which carries the bearer token, and `Content-Type: application/json`. The JSON body, passed to curl with `-d`, is made of four objects named `input`, `output`, `config` and `notifications`. The start of the command, before the body, reads:

```bash
curl -X POST https://api.zoom.us/v2/aiservices/scribe/jobs   -H "Authorization: Bearer $TOKEN"   -H "Content-Type: application/json"
```